**Q: I've just written my first few skills under `.claude/skills` for Claude Code, with no plugin around them. How can I tell whether I messed up the frontmatter in a SKILL.md?**

Use the plugin validation command:

```bash
claude plugin validate
```

Despite the word "plugin" in its name, it handles your case. Claude Code 2.1.233 (August 14, 2026) improved `claude plugin validate` so that it checked a bare `.claude/skills` directory and reported any SKILL.md file whose frontmatter failed to parse. If one of your files shows up in that report, its frontmatter is what needs correcting. The check on a bare skills directory arrived in 2.1.233, so confirm your version with `claude --version`.